`tool.output` is a content attribute on the Claude for M365 add-in's `agent.tool_execution` span, delivered to a custom OpenTelemetry collector. It holds the serialized tool output, truncated to the attribute size cap, and `tool.output_chars` gives the full length in characters. For `web_search` it holds the number of results and the API's error code, or `ok`. For `web_fetch` it holds that code, the host and the length of the page's data in characters, which for a PDF is the length of its base64 text. For `tool_search_tool_bm25` it holds the number of results. Web fetch and tool search require a Claude account sign-in.